**Q: We run five workspaces on Claude Platform. Do we have to create five separate encryption keys, one for each?**

You don't have to. On Claude Platform, the unit that a customer-managed encryption key (CMEK) protects is the workspace, but a single key can serve several workspaces. Your five workspaces could all share one key from your key management service.

The same workspace-level scope, with the same ability to share a key across workspaces, applies on Claude Platform on AWS and on Claude Models on Google Cloud (Anthropic managed). Claude Enterprise works differently: there a key covers the whole organization, and the organization is limited to one key.